`status: error` is the value recorded when the grader crashes during an eval of a Claude API application. The grader is the function that turns an output into a score, and its crash is not counted as a model failure. The grader itself is required to cope with the longest output that a model might produce, with no truncation, no timeout and no crash.